Reviewing up to a year of Claude usage is possible even though the feature is called the monthly recap. When the recap opens, it covers the past month, and clicking the dropdown labeled "Past month" at the top lets you pick the past 3 months, past 6 months, or past year. Every range stops at the last full month, so the month in progress is normally left out. It shows up only under "Past month," and only when you had no activity last month. Free, Pro, Max, and Ultra users with memory on can see the recap.